`budget_reached` is what a budgeted session in Claude Managed Agents (beta) pauses with once its list cost reaches its cap. Sessions started by a scheduled deployment, which launches agent sessions on a cron schedule, get no special treatment here. When the deployment has a budget, each session it starts acts like any other budgeted session, and the cost measured against the cap is that session's own list cost.